**Our cloud team is making the Google Cloud KMS key for Claude, and they asked me for an "organization ID". Which value is that, and where do I find it?**

They need your Anthropic organization ID, which whoever creates the key for customer-managed encryption keys (CMEK) has to have. Send the UUID alone, without the `org_` prefix.

You can copy it from either of two places:

- In the Claude Console, the Organization settings page at `https://platform.claude.com/settings/organization`.
- In claude.ai, the **Organization and access** page under **Organization settings**.

The ID goes into a label on the Cloud KMS key, `anthropic-org-<ORGANIZATION_UUID>`, where it's written in lowercase and the label's value is `true`.